**I assume that once my backend asks Claude for a streamed response, the chat page of my support bot just works without changes. Correct?**

No, the page needs work of its own. Streaming in a Claude support chatbot has two sides. The call to Claude uses the Anthropic Streaming API, which supports streaming responses. The front end then has to be set up to handle incoming chunks of text, because the answer reaches it in pieces and not as one finished message. A chat page written to wait for a single complete reply needs to be changed so that it accepts those chunks. After that, display each chunk on arrival and save the full response for users who navigate away and return.